If one of Claude's turns gets cut off in the middle of an agent run, you can increase `max_tokens` and run that turn again without leaving the beta tool runner, the Claude SDK helper that automates the tool-calling loop. Retries and parameter changes work per turn. To cap the loop as a whole, the setting to use is `max_iterations`.